Tomás, a backend developer at a ticketing company, has been hesitating to ask Claude for a review of his pull requests. He worries that each request will be charged to him personally or will eat into the usage his plan includes.

Neither happens with Claude Code Review. Reviews are billed to the organization, and it makes no difference who opened the pull request or who requested the review. The charge is based on token usage and is paid through usage credits, which are separate from the plan's included usage. When Tomás comments `@claude review` on a pull request, the tokens that review consumes draw on his company's usage credits, so the cost falls to the organization rather than to him.